**Q: When I describe my Claude skill, I think I should lead with what people get done and skip the file structure. Is that the advice?**

It is. Anthropic's "The Complete Guide to Building Skills for Claude" says to focus on outcomes, not features, because the description in a README, documentation or marketing determines whether users understand a skill's value and try it.

Its good example states the result and the time saved: "The ProjectHub skill enables teams to set up complete project workspaces in seconds — including pages, databases, and templates — instead of spending 30 minutes on manual setup."

Its bad example describes construction: "The ProjectHub skill is a folder containing YAML frontmatter and Markdown instructions that calls our MCP server tools."